Yuki is iterating on a Claude Code plugin that declares three MCP servers, the components that bring in tools from external systems. She has edited the arguments of one, deleted another and left the third alone. She has been starting a new session after every change because she doesn't know what happens to live connections otherwise.

She can run `/reload-plugins` in the running session instead. When the reload applies, Claude Code treats each of the plugin's MCP servers according to what happened to its configuration:

- The untouched server stays connected on its existing connection.
- The server whose configuration she edited reconnects.
- The server she removed is disconnected.

These outcomes hold only when the reload applies. For Yuki's three servers, that means one connection kept, one re-established and one closed.